`allow-scripts` is the npm config setting that lets a global npm 12 install of Claude Code run its postinstall step, which places the native binary. On npm 12.0.x, update to 12.1 or later first. Then check the current list, save the setting in your user config and reinstall:

```bash
npm config get allow-scripts
npm config set "allow-scripts=@anthropic-ai/claude-code" --location=user
npm install -g @anthropic-ai/claude-code@latest
```

The `set` command replaces the whole value. If `get` listed packages, include them inside the quotes, as in `"allow-scripts=@anthropic-ai/claude-code,<package>"`.